Aisha, a support engineer at an insurance firm, suspects that a Windows PC is ignoring the SSH choice stored in its registry. She has been comparing registry exports by hand and wants evidence from the app itself.

Claude Desktop leaves that evidence in `ssh.log`, in its logs directory. An available bootstrap server response replaces the registry values for `sshTransport` and `sshClientPath`, the keys that select the client for SSH remote sessions, even when it omits them. If the response leaves out one of these keys and the registry sets it, Claude Desktop 4.29.0 or later writes this phrase and the key's name to the log:

```
the device profile sets
```

Aisha searches `ssh.log` for that text. A match names the key that the response omitted, and she then sets that key on the bootstrap server, returning Windows-only values only to Windows devices.